**`client.models` (Anthropic TypeScript SDK)**

`client.models` has two methods in the Anthropic TypeScript SDK, and both send GET requests. `list` takes a parameters object, calls /v1/models, and returns a `ModelInfosPage`. `retrieve` takes a model ID and then a parameters object, calls /v1/models/{model_id}, and returns a `ModelInfo` for the model with that ID.

```ts
client.models.list({ ...params })              // -> ModelInfosPage
client.models.retrieve(modelID, { ...params }) // -> ModelInfo
```